**Q: Our ops team just got Claude Cowork and everyone wants to jump to scheduled automations. How should we pace the learning?**

Anthropic's curriculum for Claude Cowork starts with clarifying the goal: writing a brief that names what you need before Claude executes. It then moves through three durability levels, ordered by how long a feature affects your work. Basic covers the initial prompt, model selection, embedded questions and output review, taught by writing a self-contained prompt and checking what came back. Middle covers connectors, plugins and skills, used to shape a repeatable fetch-or-produce pattern. Lasting covers scheduled workflows and multi-step automations, which shape work that runs without you. The automations your team wants sit at the final level, after prompts and repeatable patterns.